Deciding whether to resend a failed project deletion comes down to three checks made in sequence, stopping at the first that applies. Look first for the header `x-should-retry: false`, which means stop. Next, a timeout or any 5xx status calls for another attempt with backoff. Last, a 429 calls for a pause of no less than `retry-after` seconds before trying again. These are the rules for non-200 results from the Compliance API's Delete project endpoint, when a Claude Enterprise organization deletes a project in the new projects experience.